**Delegating work to other agents: Messages API versus Agent SDK**

An agent that passes pieces of its work to helper agents needs some mechanism for defining and launching those helpers. On the raw Messages API there is no such primitive, and developers would have to construct their own. The Claude Agent SDK for Python ships one ready-made. Its helpers are called sub-agents, and the SDK provides them through the `AgentDefinition` pattern and the `Task` tool.